`ant apply -v` is the short spelling of `ant apply --verbose`. Either form adds two things to the plan, the preview of changes that the `ant` CLI prints for Claude API resources declared in files: resources that are unchanged, and the full values of fields. The flag affects what the plan displays.

```bash
ant apply --verbose
ant apply -v
```